A thinking summary, streamed when the Claude API's thinking `display` field is set for it, gives users of a chat UI readable text about the model's reasoning. How useful it is for the wait varies by model. On some models the summary is delivered only when thinking ends, so it fills none of the silent period. Developers should confirm the timing on the model they run, measuring the time until the user first sees anything.